**Checklist before submitting a bulk labeling batch to Claude Haiku 5.5**

This list is for jobs that send many short texts, such as product remarks, to Claude Haiku 5.5 through the Message Batches API with the Anthropic Python SDK. Batch requests run asynchronously and cost 50% of standard prices. The reference request, taken from Anthropic's end-to-end example, is built once for every index `i` and string `text`:

```python
Request(
    custom_id=f"classify-{i}",
    params=MessageCreateParamsNonStreaming(
        model="claude-haiku-5-5",
        max_tokens=1024,
        output_config={"effort": "low"},
        messages=[{
            "role": "user",
            "content": f"Classify as positive/negative/neutral (one word): {text}"
        }]
    )
)
```

- **One text per request.** A remark like "It's okay, nothing special." is inserted into the prompt by itself, and the prompt names the three labels and asks for one word.
- **Room for thinking.** Claude Haiku 5.5 thinks unless configured otherwise, and thinking is counted against `max_tokens`. The limit should not be sized to the visible word alone; the reference request allows 1024.
- **Effort in the right place.** `output_config={"effort": "low"}` is an argument of `MessageCreateParamsNonStreaming`, at the same level as `model` and `messages`. Each request in the batch carries its own setting.
- **An ID that leads back to the input.** Results return with the `custom_id` of the request that produced them, so `classify-2` identifies the third text. Saving labels as `results[result.custom_id]` and printing `sorted(results.items())` lists them by ID.
- **No unsupported fields.** A batch request can't set `stream`, `speed`, `fallbacks` or `max_tokens: 0`.